**`file_name`, `media_type`, `size_bytes`, and `data` are untrusted in Inference hooks**

`file_name`, `media_type`, `size_bytes`, and `data` describe or carry an upload in a file frame, the request that Inference hooks send to a Claude Enterprise AI security server under the beta file checks. All four are untrusted input. The caller can choose `file_name` and can influence `media_type` and `size_bytes`, and none of them need match the file. Anthropic can also clean or shorten `file_name`. The file in `data` is what the caller sent, unchecked, so it can be malformed or built to harm a parser.